**Q: Mythos Preview plus programmatic tool calling: where does that combination work?**

Only on the Claude API, through the Messages API. Programmatic tool calling is the feature in which Claude writes code that calls your tools inside a code execution container, and Claude Mythos Preview appears on its supported list for that one platform.

Claude Platform on AWS, Claude Models on Google Cloud (Anthropic managed) and Microsoft Foundry (hosted on Anthropic) don't list Mythos Preview for the feature. If you want a Mythos model on the Google Cloud or Foundry offering, Claude Mythos 5.2, Claude Mythos 5.1 and Claude Mythos 5 are supported there. Claude Platform on AWS has no Mythos model listed for programmatic tool calling.